`cma-sandboxes` and `cma-server` divide the work of self-hosted Claude Managed Agents on Kubernetes as follows:

* `cma-server` applies the database schema and keeps two servers running behind a Service.
* `cma-sandboxes` runs a dispatcher, a component that polls the server for work and hands every session a sandbox pod of its own.

Inside each sandbox pod, a worker executes the shell and file tools that the agent calls.